`/.well-known/oauth-protected-resource` is the path that SEP-985, a Model Context Protocol (MCP) proposal created 2025-07-16, introduced as a fallback for locating OAuth 2.0 protected resource metadata. After an MCP client receives a 401 Unauthorized response, it first checks the WWW-Authenticate header. When that header is missing, or carries no `resource_metadata` parameter, the client requests the well-known path from the MCP server:

```
GET /.well-known/oauth-protected-resource
```

SEP-985 has Final status and records the accepted design; the current MCP specification governs.